Latecomers keep arriving at a coding bootcamp's online lab after everyone else has been placed in groups. A teaching assistant who maintains the bootcamp's web app wants to find those people and give each of them a room.

The Breakout Rooms reference in the Zoom plugin (Anthropic's knowledge-work-plugins repository) handles assignment in the Zoom Web SDK in two steps. It first calls `getUnassignedAttendeeList`, which returns attendees without a breakout room in `response.result.unassignedAttendeeList`. It then calls `assignUserToBreakoutRoom` with the room's ID as `targetRoomId` and a numeric `userId`:

```javascript
ZoomMtg.BreakoutRoom.getUnassignedAttendeeList({
  success: (response) => {
    const unassigned = response.result.unassignedAttendeeList;
    console.log('Unassigned:', unassigned);
  }
});

ZoomMtg.BreakoutRoom.assignUserToBreakoutRoom({
  targetRoomId: 'room-id-here',
  userId: 12345678,
  success: (response) => console.log('Assigned:', response),
  error: (error) => console.error('Error:', error)
});
```

In this example the room ID is a string and the user ID is a number. The first call tells the assistant who still needs placing.